# Case study: one workspace becomes two

A company ran two workloads on Claude Managed Agents (beta) from a single workspace. One was a chat assistant that relayed text from the public. The other was an internal coding agent with a mounted GitHub repository and a build-service key stored in a vault as an environment variable credential. Both used cloud environments, since that credential type is unavailable with self-hosted sandboxes.

**The finding.** Whoever can start sessions in a workspace can reference its vaults. The application behind the chat assistant could therefore reference the coding agent's vault.

**The split.** The two workloads had different trust levels, so each moved to its own workspace. The coding application authenticates through a Workload Identity Federation rule enabled only in its workspace, which supplies short-lived Claude API access tokens and leaves no long-lived Claude API key to leak. The chat application could not use federation, so it received an API key scoped to its one workspace.

**The build key.** The credential's `networking` had been `unrestricted`, which let Managed Agents swap the real key into requests to any host that the environment allowed. It became `limited`, naming the exact build host with no wildcard, shared-hosting domain, or header-echoing host. Its `injection_location` became request headers only, because request bodies are often built from content the agent reads and a key there is more exposed. Header-only injection still lets sandbox code use the key on every host the credential allows, and the agent can do anything the key permits. The team therefore cut the key's permissions at the build service to what the agent needed.

**The repository token.** Sandbox code can fetch and push with this token throughout a session. The team replaced it with a fine-grained, minimum-permission token and kept write access only because this agent must push.